If every apply is held in a hosted deployment of the commerce-agents merchant agent (anthropics/commerce-agents), check the MCP server's config. A custom config has to set `require_host_approval=False`, as the server's `default_config` already does, because approval there comes from `always_ask` on `apply_change` in the hosted manifest. The repository offers two other ways for a host to approve changes. The portal exposes the route `/changes/{change_id}/apply` (`examples/demo_common/merchant.py`), and on the Agent SDK, `merchant-agent/runtime-agent-sdk/main.py` prompts for each change and uses `MerchantToolset.host_approve`.